**Q: I run Claude agents unattended, and each job makes many API requests. Is there a token limit for the whole job that the model actually knows about?**

Yes, a task budget on Claude Platform fits this. It is one token allowance shared by every request in the agent loop, and the model sees it counting down. It suits unattended loops like yours.

Compare it with `max_tokens`, which applies to one response, is enforced by the API and is invisible to the model. A task budget is a signal: a count the model can see and pace itself to, which nothing enforces. Signals and stops work best together, because a signal alone doesn't hold when a call stalls, and a stop alone ends the task with no answer.